A market-research startup has agents that read web pages and write competitor summaries on self-hosted Claude Managed Agents. When something goes wrong, the developer scrolls a long transcript to find the bad moment and then guesses at what to change.

Risk detection reports findings that shorten this work. A finding is a single risky act in a session. It comes with transcript excerpts and a type of risk, for example **Followed a prompt injection**. Most findings also carry a recommended fix that links to the page where the change is made. Examples include:

- **Agent:** turn off tools that the agent doesn't need, or change a tool's permission.
- **Vault:** move a secret into a vault, or replace it.
- **Memory store:** edit or remove a memory.

The developer reads the excerpt and, where a fix is recommended, follows its link.